**Q: My Claude Code watch ended saying a file changed, but I only switched back to VS Code and approved a prompt. How?**

Either action can do it. A watch, Claude's ongoing pull request work after `/ship` or `/steward`, ends whenever a file that `gh`, `git`, or `/steward` depends on is modified. Editors like VS Code may write a setting into `.git/config` on opening the repository or when you return to them. Git's settings also change with `git push -u`, `git branch -u`, and `git remote add`. Choosing "Yes, and don't ask again" at a permission prompt makes Claude Code write `.claude/settings.local.json`. Look over what changed, then restart with the command from the `Stopped watching` line.